**`await using` and `session.close()` in V2 sessions**

`await using` and `session.close()` were the two ways to close a session in the V2 API of the TypeScript Agent SDK (0.2.x or earlier, removed in 0.3.142). Declaring the session with `await using` closed it automatically when the block exited, and it required TypeScript 5.2+. Calling `session.close()` closed it manually.

```typescript
await using session = unstable_v2_createSession({
  model: "claude-opus-4-7"
});
```